A retired accountant who has joined a local debating club asked Claude to build him a sparring tool. On first use, a request appears asking for his permission, and he hesitates because he doesn't know what saying yes would do.

What he built is an artifact, an interactive tool created by Claude, and this one uses Claude while it runs. The first time an artifact uses Claude, the user sees a request and chooses whether to allow it. Allowing it lets the artifact use Claude's reasoning. For his debate simulator, that permission is what lets the tool generate counterarguments and evaluate his responses in real time, all within the tool itself. Since live pushback and evaluation are what he wants from practice, he chooses to allow the request.